**It kept writing when it should have replied**

For a wedding-toast helper, a freelancer experiments with a language model that has had only its initial training on unlabeled text. He types "Shorten this toast to five lines" and spends an evening rewording the request without dependable results.

That initial stage is called pretraining. Autoregressive language models, the kind underlying Claude, are pretrained on one objective: given the earlier text of a document, predict the word that comes next. Obeying an instruction or answering a question is not something such a model is inherently good at, and drawing out a wanted behavior often takes deep skill in prompt engineering.

Claude fits the toast helper better because it is not a bare pretrained model. Its underlying model was refined with fine-tuning (further training on additional data) and with reinforcement learning from human feedback (RLHF).